**Our rule is that code written by an agent only runs in a sandbox. Does self-hosted Claude Managed Agents fit that with dynamic workflows on?**

It doesn't. With dynamic workflows (beta, on by default), an agent writes a script that starts many other agents, and that script runs inside your server's own process. It is the only agent-written code that runs there. An interpreter keeps the script away from files, the network, other programs, environment variables, credentials and other sessions, but the interpreter itself has no sandbox around it. Keep dynamic workflows on only if your organization accepts agent-written code running outside a sandbox. Under the rule you describe, turn them off.